# Capacity planning: staying under 25 child threads in a Managed Agents session

A multiagent session in Claude Managed Agents (beta, header `managed-agents-2026-04-01`) gives every agent its own session thread, and at most 25 child threads can exist at one time. The primary thread is outside the count, as are advisor consultation threads and the threads of a workflow run. A subagent that has finished still holds its place while idle. Archiving releases that place. The step is optional, so it matters mainly when a session delegates many tasks.

| Thread situation | What to do |
| --- | --- |
| `idle` after completing its work | Archive it directly. |
| Waiting on `requires_action` | Archive it directly, because this state counts as idle. |
| `running` | Send `user.interrupt` for that thread, then archive it. |
| Belongs to a workflow run | Leave it. The server archives it, and you can't do so while the run is open. |

With the Python SDK, the call takes the thread ID and the session ID:

```python
archived = client.beta.sessions.threads.archive(thread.id, session_id=session.id)
print(archived.status, archived.archived_at)
```

Only an `idle` thread can be archived successfully, which is why a running one needs the extra step beforehand:

```python
client.beta.sessions.events.send(
    session.id,
    events=[{"type": "user.interrupt", "session_thread_id": thread.id}],
)
```

Before freeing a place, check that the thread has no further use. Being archived is one of the reasons for a `session.thread_status_terminated` event, and a terminated thread accepts no more input. The event alone doesn't prove that an archive took place: an unrecoverable error also terminates a thread, and an advisor thread terminates once its consultation is over.